PAR stands for pushed authorization request, the mechanism of RFC 9126. In Claude Platform OAuth (beta), your back end posts the authorization parameters to `https://auth.claude.com/v1/oauth/par` and receives a `request_uri`, which then goes into the browser redirect. Linked billing, where a customer links its Claude organization so your app can bill it, requires PAR. If the `request_uri` has expired or was already used, `auth.claude.com` displays an error page and doesn't redirect the browser.